Search-friendliness, as the catalog-listings skill in Anthropic's anthropics/commerce-agents repository defines it, is "which record facts the title carries". When Claude works on a listing title as the merchant agent, the skill has it bring forward the words a buyer would type, such as a capacity, a material or a size. Filler that carries none of those facts is to be dropped from the title.